Forty veterinary clinics belong to one group, and its operations engineer spends Friday afternoons clicking through admin screens to check which extras Claude has in each region's Slack channels. She wants her own internal tooling to do this, and she first needs to know whether her company qualifies.

The fit is plugin management for Claude Tag Bundles, part of the Claude Tag API on Claude Platform. A Bundle gives Claude tools in the Slack channels and workspaces that it's attached to, and it can load plugins into Claude's sessions. Through the API, her systems can read a Bundle's plugins, add to them and remove from them.

Two conditions apply. The feature is in beta, with the beta header `experimental-claude-tag-2026-10-21`. The Claude Tag API is also available to Claude Enterprise organizations only, so the clinic group must be one before she writes any code.